Every reply that Claude drafts for a bike-rental company's support inbox opens with an apology about a late refund, even when the customer only asked about opening hours. The developer checks the prompt and finds that all of its sample replies were refund complaints.

Examples given to current Claude models (Claude 4.6 and later models and Claude Haiku 4.5) should have two qualities. They should be relevant, which means they closely mirror the actual use case. They should also be diverse: they cover edge cases and vary enough that Claude doesn't pick up unintended patterns, such as the repeated apology.

The developer rebuilds the set from messages like those the inbox really receives: a question about hours, a damaged-bike report, a group booking, and, as an edge case, a message that asks two unrelated things at once.